A developer at a logistics company has built a Model Context Protocol (MCP) server with an operation that reconciles a month of shipping records. The job takes minutes, and dispatchers stare at a frozen screen wondering whether it crashed. She has been thinking about adding a second operation that the client would call repeatedly to ask how far along things are.

MCP, in specification version 2026-07-28, already covers this need with progress tracking for long-running operations. It works through notification messages: while a request issued by the client is still running, the server MAY send progress notifications that report its status. The client opts in by putting a `progressToken` in the request's metadata, and the server's updates use the method `notifications/progress`. The feature is optional, so her server is allowed to report on the reconciliation but is not required to.